Three sets of values make up the `anthropic-beta` header when the public beta Anthropic Terraform provider reads Claude Tag Bundles. The first is `experimental-claude-tag-2026-10-21`, which goes out every time, with no configuration needed. The second is whatever the provider-level `betas` contains. A configuration that needs further header values supplies the third set as a List of String in the optional `betas` argument of the `anthropic_beta_claude_tag_bundles` data source.